Once an authorization server's `issuer` has moved to a tunnel hostname under the split metadata method for a Claude Enterprise MCP tunnel, the MCP server has to direct Claude to that same value. The match must be exact, and a path in the issuer is carried over too. An MCP server on route `docs` with its authorization server on route `auth` would publish:

```json
{
  "resource": "https://docs.abc123.tunnel.anthropic.com/mcp",
  "authorization_servers": ["https://auth.abc123.tunnel.anthropic.com"]
}
```

That excerpt shows `authorization_servers` in `/.well-known/oauth-protected-resource`.